**Q: Subagents vs. parallel sessions in Claude Code: same thing, different name?**

They are different tools for different problems. A parallel session is another full Claude Code instance on a separate task in its own Git worktree, and parallel sessions raise the number of tasks an engineer can have in flight. A subagent is a scoped helper inside a single session, with its own context window and tool limits, and subagents keep each session focused on its own task. To work on an auth feature and a rate-limit fix at the same time, open two parallel sessions. To keep codebase exploration or app verification out of one session's main context, use a subagent. The two combine: several sessions can run at once, each using subagents.